**Which `powershell.exe` is chosen, and how fast it runs**

On a Windows machine lacking Git Bash and with no `pwsh` on PATH, a `powershell.exe` listed earlier on PATH now loses to the one in System32. This came with a start-up improvement in which PowerShell's standard install locations are checked at once. Separately, each PowerShell tool command became quicker, by up to about half a second. These Windows improvements shipped in version 2.1.327 of Claude Code.